In a team of Claude API agents, a lead receives a task in its first `user` message and each helper that it starts receives a brief. Anthropic's elapsed-time technique, measured on Claude Opus 5.5, adds one line in both places: after a blank line at the end of the task, and at the end of every helper's brief. A single agent needs only the first placement. That line is the time sentence, "Time matters here: do not spend time that can be avoided, and the earlier a correct result is obtained, the better."